Apache 2.0 is the license that covers the materials for Anthropic's 45-minute Claude Managed Agents workshop in which participants compete to collect the most Minecraft diamonds. The workshop is not an official Minecraft event, and the Minecraft trademarks, characters and game are the property of Microsoft / Mojang. These Apache-licensed materials, with the license text referenced as `LICENSE`, make up Agent Battle in the `anthropics/cwc-workshops` repository.